**Why does it matter so much what's in `PROXY_IMAGE` on a Compose-based MCP tunnel?**

The daily renewal also runs the image in `PROXY_IMAGE`. For that reason, a Docker Compose install of a Claude Enterprise MCP tunnel may use only digests that you verified with cosign or built yourself, in both `PROXY_IMAGE` and `TUNNEL_CLIENT_IMAGE` in `.env`.

When you upgrade, handle each variable by its case. If you just rebuilt that image on the new release to include a forward proxy's CA and pinned the result, keep the pinned value. For any other image, set the new release's digest. Work in the install's deployment directory, and edit `.env` only after the release has passed verification.